A Claude Code mod that needs the raw bytes of an attached image or document can get them inside its `prompt.submit` hook through `$.prompt.media`. A mod that needs to know how the session signed in calls `$.session.identity()`, which adds the organization and email only if managed `forceLoginOrgUUID` includes that organization. Both arrived in Claude Code 2.1.299 on October 14, 2026, and both are meant for mods that managed settings installed.